**Why a retry works for an unreadable environments list**

Claude Code asks the server for your cloud environments list afresh whenever you repeat an action that needs it, such as creating a cloud session from the CLI. A second attempt is therefore the first thing to try after an unreadable answer, and status.claude.com is where to look for an active incident if repeated attempts fail. These steps apply to the usually short-lived error that begins `The cloud environments service returned` and reports an empty response or an unexpected format.